**Comparison: tasks, lists and folders in the ClickUp connector for Claude**

The ClickUp connector, which links AI agents like Claude to a ClickUp workspace, lists 24 tools in the Claude marketplace, and each name begins with `clickup_`. Half of them create, get or update one of three ClickUp objects: tasks, lists and folders. Setting those twelve side by side shows where the coverage matches and where it differs.

| Action | Task | List | Folder |
|---|---|---|---|
| Create | `clickup_create_task` | `clickup_create_list`, `clickup_create_list_in_folder` | `clickup_create_folder` |
| Get | `clickup_get_task` | `clickup_get_list` | `clickup_get_folder` |
| Update | `clickup_update_task` | `clickup_update_list` | `clickup_update_folder` |
| Bulk | `clickup_create_bulk_tasks`, `clickup_update_bulk_tasks` | none listed | none listed |

All three objects share the same trio of create, get and update. Lists have a second creation tool, which makes a list inside a folder. Tasks are the only object with bulk tools, which create or update multiple tasks at once.

A different group of three tools is for searching and viewing the workspace: `clickup_search`, `clickup_get_workspace_hierarchy` and `clickup_get_workspace_tasks`. Two similar names are easy to confuse here. An individual task belongs to `clickup_get_task`, whereas `clickup_get_workspace_tasks` concerns tasks in the workspace.

The nine tools that remain cover comments (two), file attachments (one), tags (one) and time tracking (five).